**Why External Storage status isn't a monitoring signal**

A bucket registered as External Storage in the Claude API (beta) can stop working while its status still reports a pass. The status holds only the result of the most recent recorded check, along with an RFC 3339 timestamp for when the check ran, so it shouldn't serve as monitoring. The pass-or-fail flag is `healthy` and the timestamp is `last_checked_at`. Both fields are part of the status when its `type` is `available`, `active` or `draining`.